**Editing and sharing Claude Design, Claude Slides, and Claude Docs output**

Claude Design (visuals, mockups, prototypes, one-pagers), Claude Slides (presentations), and Claude Docs (real-time documents) all follow the same path after creation. You can edit the result yourself, or you can tell Claude what to change. When it is ready, you share it by link or export it. You request these in unified Claude, where chat and Claude Cowork share a conversation, on Pro, Max, and Ultra plans or on Team and Enterprise plans with **Chat and Cowork unified** turned on.